**In my Claude classification eval, "none" is a valid label. Can the parser fall back to "none" when it can't read the response?**

No, give that situation a different label. "None" should mean that the model asserted a negative, as in "no vulnerabilities found". A response that is empty, crashed, truncated or unparseable is no answer at all.

If both land on the same label, a runner that errors on every input scores identically to one that carefully examined each input and found nothing. The score can then no longer show you that the pipeline is broken. Check the grader for this in any detection, classification or retrieval eval where "none" is a legitimate answer.